**Too few cases to hold any back**

Some evals for a Claude app have a small set of cases, and some use pairwise ordering, ranking or another metric that breaks apart within a slice. Iterating on either kind calls for scoring all cases in every round and repeating each prompt to reduce noise. No fixed slice is reserved for the analyzer, which instead opens a few chosen failure transcripts when deciding what to change. In hill-climbing terms, this is the option of skipping the train/test split.